**Train failure count**

The train failure count is how many failing cases fall in train, the eval slice whose transcripts are analyzed each round while hill-climbing a Claude-powered app. A workable count runs from a handful to a couple dozen, enough for a pattern to show. The right way to reach it is to make train big enough. Hand-picking the worst cases is the wrong way. Once train is drawn, the analyzer remains free to concentrate on the failures inside it.